An IT training platform uses Claude Fable 5 to draft lessons for system administrators. Now and then a request is declined by a classifier, and the instructor gets no lesson. The developer has started writing a wrapper that spots these cases and resends the request to a different model.

Claude Platform has a parameter for this job. A decline of this kind is a classifier refusal, and the `fallbacks` parameter lets a developer handle it by retrying on another Claude model. For the training platform, `fallbacks` is the feature to reach for before finishing the wrapper: a lesson request refused on Claude Fable 5 (`claude-fable-5`) can be retried on a second Claude model. Anthropic covers the parameter under the topic "Refusals and fallback".